**Q: What do I put in the ticket to our network team before sending a Claude Enterprise MCP tunnel through their HTTP proxy? I'd guess allowing the hosts is enough.**

Allowing the stack's connections to Anthropic is a prerequisite, but the ticket needs more. Ask the team to configure the required forward proxy settings for MCP tunnels, and state one rule explicitly: the forward proxy must put no time limit and no size limit on the connection. That rule covers every forward proxy, whether or not it intercepts TLS.

"Forward proxy" here means your network's outbound HTTP proxy, not `mcp-proxy`, which is the tunnel stack's own proxy. If the stack is already running, add a second request: leave the direct route to Anthropic open until you confirm that the tunnel client uses the forward proxy.